A host that loses its connection to a running session and comes back needs to know which background tasks are still live. With the Claude Agent SDK for TypeScript v0.3.239 or later, it can get that answer without waiting for a task to start or end: Claude Code sends the current live set, even an empty one, as a `background_tasks_changed` message following its response to a repeated `initialize` control request. On earlier versions, Claude Code sent no such snapshot. One call that issues the repeated request is `reinitialize()`.